The on-call engineer for a city parking app has two tickets with the same symptom: Claude declined, a second model was tried, and the second attempt ended in an error. One ticket concerns the quick-reply feature. The other concerns an assistant that calls tools to look up permits.

Both features rely on client-side fallback, the beta SDK middleware for the Messages API that retries refused requests on listed models. Its retry has two known ways to fail:

- **Fast mode.** The retry keeps `speed: "fast"` from the original request, and it can fail when the fallback model lacks fast mode.
- **Message threads.** The retry fails on a request that continues a thread. The SDK tool runner uses threads by default.

The engineer checks the first ticket's request for `speed: "fast"` and checks whether the second ticket's request came from the tool runner.